`builtinBrowserEnabled` turns on the built-in browser of Claude Desktop on third-party (3P) when it is set to `true`. The browser has a site safety check that uses `releases.claude.com`, so the perimeter firewall, the corporate boundary that controls what a device can reach, must allow that host. Traffic to `releases.claude.com` is HTTPS on port 443, and a rule by hostname (SNI) is enough.